A C# developer who wants to work with agents, sessions and environments on Claude Platform can do so from the official Anthropic C# SDK. Each of the three has its own path on the client, namely `client.Beta.Agents`, `client.Beta.Sessions` and `client.Beta.Environments`. Together with related namespaces, these paths make up the SDK's support for Managed Agents, which is in beta.